**Q: What does `/debug` in Anthropic's Engineering plugin do?**

It runs a structured debugging session to find and fix issues systematically. The debug skill belongs to the Engineering plugin in Anthropic's knowledge-work-plugins GitHub repository, and it takes Claude through four steps in order. Reproduce establishes expected versus actual behavior and the exact steps that trigger the problem. Isolate narrows down the component, service, or code path. Diagnose tests hypotheses to find the root cause. Fix proposes a change with an explanation and suggests tests to prevent regression. The plugin is primarily designed for Cowork, Anthropic's agentic desktop application, and it also works in Claude Code.